**GitLab configuration (public beta)**

A GitLab configuration holds the access token that claude.ai organization sync uses to read a plugin marketplace repository on a given GitLab host. An Owner adds it at **Organization settings > Git providers**, and it must exist for that host before a marketplace can be synced from gitlab.com or a self-managed GitLab instance. GitLab configurations are in public beta, and plugin marketplace sync is the only thing they apply to.